Dashiell runs platform engineering for a team that answers the same tool permission prompts in Claude Code again and again. He has rules in mind for which requests should pass and which should be refused, and he would like his own logic to make those calls.

The mechanism is a hook, custom logic attached to an event in Claude Code. Version 2.0.45 added the `PermissionRequest` hook to automatically approve or deny tool permission requests with custom logic.

He then asks whether such a hook can go past a single yes or no. A later release, Claude Code 2.0.54, enabled `PermissionRequest` hooks to process "always allow" suggestions and apply permission updates. Approving and denying therefore dates from 2.0.45, and handling "always allow" suggestions needs 2.0.54.